# How the contract-review skill pulls a contract from DocuSign

Anthropic's Small Business plugin, published in the anthropics/knowledge-work-plugins repository on GitHub, includes a skill called contract-review. One of that skill's reference files, `docusign-fetch.md`, directs Claude to use the DocuSign MCP connector to pull envelopes that are awaiting signature, so that the contracts in them can be reviewed. An envelope is the DocuSign item that holds a document and has recipients and a status. The connector supplies the tools named below.

**Step 1: List the pending envelopes.** Call `getEnvelopes` with a status. The two statuses for envelopes awaiting recipient action are `sent` and `delivered`.

```
Tool: getEnvelopes
Params: { status: "sent" }  // or "delivered"
```

**Step 2: Read the list.** The reference file says that the call returns a list of envelopes with five fields:

- `envelopeId`
- `emailSubject`
- `createdDateTime`
- `status`
- `recipients`

**Step 3: Open one envelope.** Take the `envelopeId` of the contract to be reviewed and pass it to `getEnvelope`, which provides the full envelope details.

**Step 4: Download the document.** With the details in hand, download the document so that it can be read.

The two tool names differ by a single letter. The plural `getEnvelopes` takes a status and lists envelopes, while the singular `getEnvelope` takes an `envelopeId` and returns the details of that one envelope.